# Design Note: A Skill Lookup Tool on Google Cloud (Anthropic Managed)

**Goal.** An internal tool shows the details of one skill by calling Get Skill, the beta Claude API endpoint `GET /v1/skills/{skill_id}`. The team reaches Claude through Google Cloud (Anthropic managed).

**Request.** On this platform, the Google Cloud project and the workspace ID are segments of the URL path, and the bearer token is an access token printed by the gcloud command-line tool:

```bash
curl https://claude.googleapis.com/v1/projects/$ANTHROPIC_GOOGLE_CLOUD_PROJECT/locations/global/workspaces/$ANTHROPIC_GOOGLE_CLOUD_WORKSPACE_ID/invoke/v1/skills/$SKILL_ID \
    -H 'anthropic-version: 2026-10-21' \
    -H "Authorization: Bearer $(gcloud auth application-default print-access-token)"
```

The host is `claude.googleapis.com`, the location segment is `locations/global`, and the familiar `/v1/skills/$SKILL_ID` path follows `/invoke`.

**Decision 1: separate the platform settings.** Get Skill has example requests for the Claude API at `api.anthropic.com`, Claude Platform on AWS and Microsoft Foundry as well as for Google Cloud (Anthropic managed), four platforms in total. The tool keeps the base URL and the authentication step in one module so that another of these platforms can be added later.

**Decision 2: share the version value.** Each of the four example requests sends `anthropic-version: 2026-10-21`, so the tool defines that header once and doesn't vary it by platform.

**Decision 3: model the response on `BetaSkill`.** The endpoint returns a `BetaSkill` object. The tool's detail view shows the fields that the example 200 response contains:

- `id`
- `display_name`
- `latest_version_id`
- `source`
- `type`
- `created_at`
- `updated_at`

One call returns one skill, so the view needs a skill ID before it can make the request.